**What actually happens when the Inference hooks circuit breaker opens, and what trace does it leave?**

The breaker trips after sustained webhook failures (timeouts, non-200 responses, bad bodies, unreachable endpoints) that are attributable to your AI security server. Enforcement stops at that point. Anthropic stops contacting the server, apart from recovery checks that begin 3 minutes later, and your Claude Enterprise organization's failure handling setting decides the outcome of every request.

The trace is small. The Activity Feed gets one `inference_hooks_circuit_breaker_tripped` activity for each trip. Per-request Inference hooks activities aren't recorded while the breaker is tripped, so that single entry is all the feed holds for the window.